**Values of `effortLevel`**

Claude Code's `effortLevel` setting, which gives a default effort level to models with no saved level, is a string with four accepted values:

- `"low"` applies the least reasoning and suits short, scoped, latency-sensitive tasks that aren't intelligence-sensitive.
- `"medium"` reduces token usage for cost-sensitive work that can trade off some intelligence.
- `"high"` balances token usage and intelligence.
- `"xhigh"` gives deeper reasoning at higher token spend.

```json
{
  "effortLevel": "medium"
}
```